Token use in Claude Managed Agents comes from every agent taking part in a workflow run. A developer who has asked for a low-cost agent therefore gets a config without multi-agent runs, and so does one whose job is simple, such as fixing a typo in one file. The feature that stays off in these cases is dynamic workflows, meant for jobs with several agents or many pieces.